`content` and `content_size_bytes` are read-only attributes in the `items` of `anthropic_beta_memories`, the Anthropic Terraform provider's data source for listing a memory store. `content` holds the memory's UTF-8 text, which can be at most 100 kB (102,400 bytes), and it is `null` when the response uses `view=basic`. `content_size_bytes` is a number giving the size of the content in UTF-8 bytes, and it is set regardless of the `view` argument.